Zingage, an AI agent platform for home-based care that runs its reasoning on Claude, brought average issue resolution to under 5 minutes, according to Anthropic's case study on the company. Manual coordination had taken 20–30 minutes. The case study also gives a second timing figure: under 40 minutes from a caregiver call-out, when a caregiver reports being unable to work a shift, to a confirmed replacement.